**Q: I'm new to security reviews and trying to follow the Claude Security plugin's configuration audit. Besides settings that switch off a protection, it also looks for settings that contradict each other. What does that mean in practice?**

Those are inconsistent combinations, the second finding class of the Configuration Interaction Audit in the Claude Security plugin for Claude Code. An inconsistent combination is an assignment of options that the code requires to be excluded, but that the program accepts with no error, no warning and no documented description. It has one of three consequences: an enabled feature is made unusable while its code stays reachable, attack surface that the combination implies is off remains reachable, or two mutually exclusive features leave an undefined winner.